Volunteers at a community theater manage Claude add-ons through a small dashboard. One upload shows up as `playbill-layout`, which looks too technical to the director, and the developer also worries that a second upload titled "Playbill Layout" would clash with the first.

These add-ons are custom Agent Skills on the Claude API, each a folder with a `SKILL.md` file plus any scripts or resources. When a Skill is created, `display_name` is optional. If it is left out, it derives from the `name` in `SKILL.md`, a field limited to lowercase letters, numbers and hyphens.

Supplying an explicit `display_name` at creation gives a friendlier label of up to 255 characters. It does not need to be unique within the workspace, so two Skills may share "Playbill Layout". The dashboard should therefore use the Skill's ID to tell them apart.